Preserved thinking, the Messages API rule that a thinking block (Claude's encrypted reasoning) must be sent back with the same system prompt, tools, and messages that produced it, depends on account age for four models. On Claude Fable 5.1, Claude Opus 5.5, Claude Sonnet 5.5, and Claude Haiku 5.5, it applies only to API accounts created on or after August 31, 2026 (00:00 UTC). Accounts created before then aren't subject to it on these models. Claude Fable 5.2 and Claude Mythos 5.2 have no such cutoff.